**Runbook: preparing a new laptop for Java work on Claude Managed Agents**

Follow these steps on a fresh development machine. They apply to the Anthropic Java SDK, which exposes Claude Managed Agents as a beta feature under `client.beta()`.

**Step 1. Check the build file.** The project's `pom.xml` needs the SDK, which already contains the Managed Agents bindings. The group is `com.anthropic`, the artifact is `anthropic-java`, and Anthropic's Managed Agents example for Java pins version 3.24.0.

```xml
<dependency>
    <groupId>com.anthropic</groupId>
    <artifactId>anthropic-java</artifactId>
    <version>3.24.0</version>
</dependency>
```

**Step 2. Supply credentials outside the code.** Any one of these is enough:

| Source | What you do |
|---|---|
| `ANTHROPIC_API_KEY` | Set the environment variable |
| `ANTHROPIC_AUTH_TOKEN` | Set the environment variable |
| `ant` CLI profile | Run `ant auth login` |

`ant` is the Anthropic CLI. If you have already signed in with it, the resulting profile counts as a credential source and the Java client can use it.

**Step 3. Build the client the default way.**

```java
import com.anthropic.client.okhttp.AnthropicOkHttpClient;

var client = AnthropicOkHttpClient.fromEnv();
```

The factory method takes no arguments because it looks the credentials up from the environment. The Java line is the same whichever row of the table you chose, so two developers with different sign-in habits can share one file.

**Step 4. Resist the shortcut.** Pasting a key into a string literal to get a first run going is discouraged. For local development, `fromEnv()` is the preferred approach, and it leaves the secret out of the source files.